When the person who generated a key departs from a Claude Enterprise organization, a plugin pipeline that authenticates with that key keeps running. The reason is ownership: the credential belongs to the organization itself. This holds for the Enterprise Admin API keys that the Plugins API uses, which must be kept out of source control and not passed around to others.